A plugin eval run cut off by an API error used to be graded anyway: `claude plugin eval` applied the graders, its pass/fail checks, to whatever output the run had produced. The current behavior is different, since such a run scores 0 and triggers the stderr warning "ended on an API error and scored 0 without grading". The older grading behavior applied to Claude Code versions before v2.1.299.